Luis is refreshing an older notebook about calling Claude. The URLs in it all still open, but he suspects that some lead to stale pages or describe models that have been deprecated, and he wants to know what a reviewer would look for.

In the anthropics/claude-cookbooks repository, the link-review command (`.claude/commands/link-review.md`) has a part titled "Specific Checks for Anthropic Content." It tells Claude to verify four things:

- Links to Claude documentation should point to the latest versions.
- API documentation links should be current.
- Model documentation should reference current models, not deprecated ones.
- GitHub links should use the correct repository paths.

These come in addition to the command's general link quality checks. For Luis, a link that opens but lands on documentation for a deprecated model would still fall short, as would a GitHub link with the wrong repository path.